You sign in at your terminal, run Terraform against the Claude API, and find that it didn't use the login. The likely cause is a leftover variable such as `ANTHROPIC_API_KEY`, which comes earlier in the Anthropic Terraform provider's credential lookup order and therefore wins. Once it is unset, nothing else needs configuring, since `ant auth login` always makes the profile it just signed in the active one and the provider finds it on its own.